**Q: Could someone paste a couple of real instruction lines that call MCP tools from an Agent Skill? I learn better from samples.**

Here are two lines as they would appear in a Skill's markdown instructions:

```markdown
Use the BigQuery:bigquery_schema tool to retrieve table schemas.
Use the GitHub:create_issue tool to create issues.
```

Read each reference in two halves. The part before the colon names the MCP (Model Context Protocol) server, so `BigQuery` and `GitHub` are servers. The part after the colon is a tool within that server: `bigquery_schema` lives on `BigQuery` and fetches table schemas, while `create_issue` lives on `GitHub` and creates issues. Both follow the fully qualified pattern `ServerName:tool_name`, which a Skill should always use for MCP tools.